**Q: I set `CLAUDE_AUTOCOMPACT_PCT_OVERRIDE` for my cloud sessions. My understanding is that the main conversation still follows it after 2.1.323. Is that right, and what doesn't?**

That's right: the main conversation still follows `CLAUDE_AUTOCOMPACT_PCT_OVERRIDE`. Claude Code 2.1.323 narrowed its reach elsewhere in Anthropic-hosted cloud sessions. The variable stopped applying to auto-memory extraction there, and in some sessions it also stopped applying to `/btw`. Note the two conditions. The change concerns Anthropic-hosted cloud sessions, and the `/btw` part holds for some of those sessions rather than all of them.